**Q: I've reviewed plenty of consulting agreements where the assignment only reaches IP made on company equipment. Does Anthropic's clause review skill catch that kind of narrow drafting?**

Yes. The `ip-clause-review` skill in the claude-for-legal `ip-legal` plugin has Claude ask how far the assignment reaches: all IP created in the course of the engagement, only IP related to the company's business, or only IP created using company resources. A narrow scope is not automatically a problem. The skill counts it as a gap if the work product is expected to range broadly.

Claude also examines the pre-existing IP carveout, which is the list of what the counterparty excludes from the assignment. The two questions there are what gets excluded and whether the list is specific or open-ended.